# What a Claude Desktop SSH session puts on a remote machine

An SSH session in Claude Desktop runs Claude Code on a remote machine. To make that possible, Desktop by default installs two programs in `~/.claude/remote/`: Claude Code itself, and a helper program, named `server` on Linux and macOS. The installation is per user, so each account that Desktop logs in as gets both programs. They run as that account, and neither installing nor starting them takes `sudo`. An administrator should review the account's rights on the machine, including its `sudo` rules.

On Linux and macOS, four folders under `~/.claude/remote/` divide the installation. The `srv/` folder holds the helper, one folder per version, and `ccd-cli/` holds Claude Code, one file per version. In `run/` are the helper's socket, its log, and the token that Desktop presents to the helper. Plugins, skills, and MCP server values that Desktop copies go in `plugins/`.

Session content lives outside that tree. Message attachments go to `~/.claude/uploads/`, while Claude Code's data, session transcripts among it, is in `~/.claude/` and `~/.claude.json`. These paths aren't exhaustive: Claude Code and the programs it starts can write to other places, such as `~/.ccd/t/` for temporary files.

Desktop also signs Claude Code in on the remote machine for the person using Desktop. The exception is an organization that runs Desktop on a third-party provider.

Closing Desktop doesn't necessarily stop any of this. On Linux or macOS, Claude Code runs under the helper process, and both can continue after Desktop quits or disconnects. After 30 days without a connection from Desktop, the helper stops and ends every Claude Code process beneath it.